**If I put a Claude model ID in my production config, can the model behind it get swapped out on me?**

No. A Claude model ID identifies one pinned version of a model, and the underlying model stays constant for as long as that ID exists. A request that names `claude-opus-4-8` today and one that names it later in the ID's lifetime reach the same model.

The guarantee has one limit: it applies to model IDs only. The Claude API also accepts convenience aliases for some earlier models, which are short names such as `claude-haiku-4-5`, and those fall outside the promise. For Claude Haiku 4.5, the pinned ID is the dated one, `claude-haiku-4-5-20251001`.